The webhook TTL (time-to-live) in SEP-3415, the Model Context Protocol (MCP) Events Extension (created 2026-10-05, status Final), is suggested by the client, and the server's grant is authoritative. The grant SHOULD only shorten the suggestion, with one exception: the server may clamp it up to a server minimum. The "less than or equal" rule keeps the server from delivering past the client's expected lifetime, and the floor exception protects servers from refresh storms.